**Okta only? We use a different identity provider.**

Okta isn't required. The AWS example deployment of Claude apps gateway uses Okta simply as its sample identity provider (IdP), the service that your developers sign in through. The gateway works with any IdP that is compliant with OpenID Connect (OIDC), so the thing to confirm about your provider is OIDC compliance. The AWS walkthrough's prerequisites are written around an Okta OIDC web application, and the details that are specific to each IdP are covered in the gateway's Identity provider setup guidance, which is where to look when you substitute your own provider for Okta.